**Q: My teammate logs in to Claude Code through our company plan and I use an API key. Am I getting a different version of the tool?**

No, you both get the same tool. Your sign-in method, either a Claude Enterprise seat or an API key, determines how your usage is metered, and everything else about Claude Code behaves the same way. Your teammate's Enterprise seat draws on a pool of usage included in the organization's plan, while your API key is billed per token on a pay-as-you-go basis. The model each of you starts with can differ, because the default model depends on the sign-in method and the organization's settings. Running `/model` shows which model is active.